A contractor's permit assistant on Claude Opus 4.5 has three home-made parts: a splitter that chops building codes into pieces, a script that clicks through city web forms, and a timer that demands status notes. The developer wonders what Claude Opus 5.6 offers for each. What counts as new depends on the starting model:

* **Context window:** From Claude Opus 4.5 or 4.1, it grows from 200k to 1M tokens, with no beta header.
* **Browser use tool:** Claude Opus 5.6 supports it for tasks inside webpages, a gain from Claude Opus 4.7, 4.6, 4.5 or 4.1.
* **Progress updates:** Claude Opus 5.6 writes its own during long agentic tasks, a change from Claude Opus 4.6, 4.5 or 4.1.

All three apply from Claude Opus 4.5. When resizing the splitter's pieces, allow for the same text taking up to about 35 percent more tokens.